Anthropic has just confirmed that records of staff views are now enabled for a bike-share support bot's organization, and the developer waits for an email containing a fresh URL and secret. None arrives, so he wonders whether setup stalled.

Nothing is missing. Access Transparency on Claude Platform needs no new endpoint and no new credentials. Its `anthropic_access` activities appear in the organization's existing Compliance API Activity Feed, read with the existing Compliance Access Key. Any audit, export or SIEM (security event monitoring) integration that already consumes the Compliance API continues to apply.

His next step depends on one check. If the Compliance API is already on, he reads the feed as before and looks for `anthropic_access`. If it is off for the organization, he must first turn it on and create a key.